Tomasz, a growth marketer for a language-learning subscription, has an interview study ready but is unsure how to put it in front of people. Some he wants to catch while they use the app, and others are a specific group he has already chosen.

A study that Claude launches through the Perspective AI connector can reach people in three ways, according to its Claude marketplace listing. It can go out by shareable link, it can be embedded in the company's own product, or it can be shared with invited participants. Perspective AI runs these studies as conversations with an AI interviewer. For the learners inside the app, Tomasz can choose the embedded option. For his selected group, he can share the study with invited participants, and Claude is able to create invite links for them.